Setting up a new vendor record, the accountant at a Canadian wedding-photography studio needs three answers from the developer who added Claude API caption drafting: is the charge fixed, in which currency, and how is it paid?

Claude API billing is based on actual monthly usage. A busy June with many galleries will cost more than a quiet January, so the record should list a variable amount.

All payments are in USD. The studio keeps its books in Canadian dollars, so the accountant should mark this vendor as a US-dollar expense.

Both credit card and invoicing options exist. Standard accounts can pay with major credit cards, managed on the Billing page of the Claude Console at `platform.claude.com/spending/billing`, and enterprise customers can arrange invoicing and other payment methods.